# Design Note: One Shared Agent, Per-Session Experiments in Claude Managed Agents

**Goal.** Our team runs one agent in Claude Managed Agents. We want to try prompt and model variants, call an outside service that needs a secret, and learn about failures without a polling job.

**Decision 1: Use session overrides for experiments.** When a session is created, the `agent` value can be passed with this type:

```
type: "agent_with_overrides"
```

An override can replace the model, the system prompt, the tools, the MCP servers or the skills. It applies to that one session and leaves the agent itself as it was. We considered updating the agent for each trial and rejected it, because an experiment should not alter the configuration that other sessions start from.

**Decision 2: Choose where the secret is substituted.** The outside service's key is stored in a vault as an environment variable credential. Such credentials have an `injection_location` setting. Substitution of the credential's value happens at egress, as the agent's request goes out, and the setting determines the target: the outbound request headers, the request body, or both. Our service reads its key from a header, so we select headers. A service that expects the key inside the payload would call for the body option.

**Decision 3: Replace polling with webhooks.** As of June 30, 2026, Managed Agents webhooks report on agent, deployment and deployment run lifecycles. We will handle three situations. A newly published agent version is posted to the team channel, which tells us that a change was made to the agent itself. A paused deployment notifies its owner. A failed scheduled run opens a ticket.